**Q: I'm new to programming and only know the JetBrains name from AI tools. Has the company been around long, and what is it trying to do?**

JetBrains has helped developers work efficiently since 2000, according to Anthropic's customer case study on the company. It is a leader in integrated development environments, or IDEs. Its mission is to make the development process more productive and enjoyable by creating tools that understand developers' work and how they write code. When large language models and generative AI emerged, JetBrains saw an opportunity to transform its approach, and it went on to use Claude in Amazon Bedrock for its AI-enhanced development tools.